`sandbox.network.allowManagedDomainsOnly` locks Claude Code's sandbox network allowlist to what managed settings define. It is a Boolean that defaults to `false` and goes only in managed settings, which your organization deploys. When it is `true`, the sandbox honors only managed allow entries, such as `allowedDomains` and `WebFetch(domain:...)` allow rules, and blocks a non-allowed domain automatically. By default, the `WebFetch` tool doesn't read this key, so its own permission rules still apply.